**So someone in the meeting asks to flip the AI features. How does my Zoom app find out who asked, which way they want it, and how do I say yes or no?**

All of that comes through one callback in the Zoom Meeting SDK for Windows: `onAICompanionFeatureSwitchRequested(IAICompanionFeatureSwitchHandler* handler)`, which fires when a user has requested to toggle AI Companion features. `GetRequestUserID()` on the handler gives the requester's ID, and `IsTurnOn()` gives the direction. To answer, call `Agree(deleteAssets)` or `Decline()`. The example in the partner-built Zoom plugin of Anthropic's knowledge-work-plugins repository null-checks the handler and agrees with `deleteAssets` set to false:

```cpp
if (handler) {
    unsigned int requesterId = handler->GetRequestUserID();
    bool isTurningOn = handler->IsTurnOn();

    bool deleteAssets = false;
    handler->Agree(deleteAssets);
    // or handler->Decline();
}
```